A freelance web developer in Nairobi wanted to follow Anthropic's developer events but could not travel to another continent for a single day. He asked a friend whether there was any way to watch from his desk.

There was. Anthropic announced that three Code with Claude events would be livestreamed: San Francisco (May 6), London (19 May) and Tokyo (10 June). Code with Claude is Anthropic's series of developer events, offering workshops, live demos of new capabilities, and conversations with the teams behind Claude. Watching required registering first. The Code with Claude Tokyo page invited people to register for livestream access and said Anthropic would send details closer to the event. Livestream access was free, so he needed only to register and wait for those details.